**Q: As threads get announced on the stream, can I bucket them by run right away, or must I fetch each one first?**

You can do it from the event. In Claude Managed Agents (beta), a thread created for a dynamic workflow run carries that run's `workflow_run_id`, and the `session.thread_created` event that announces the thread carries the same value. Every thread outside a run has `workflow_run_id` set to `null`, and so does its `session.thread_created` event. A null check therefore separates the two groups.

This Python example treats events as parsed JSON dictionaries:

```python
def bucket(event, by_run, other):
    if event["type"] == "session.thread_created":
        run_id = event["workflow_run_id"]
        if run_id is None:
            other.append(event)
        else:
            by_run.setdefault(run_id, []).append(event)
```